On Get Plugin Marketplace, in the Claude API's beta Plugins API for Claude Enterprise organizations, the `organization_id` query parameter is tightly limited for most keys. A `read:org_audit` or `read:compliance_org_data` key created for all of a parent organization's linked organizations can use it to read a child organization. Any other key may pass only its own organization's ID there. If such a key names a different organization, the endpoint returns a 404.